Heap memory mode is the setting that the Zoom plugin's Linux troubleshooting guide recommends for Zoom Video SDK apps that crash with large video frames. It is chosen through the `videoRawDataMemoryMode` member of the init parameters, and it also appears as an item on the guide's quick diagnostic checklist.

```cpp
init_params.videoRawDataMemoryMode = ZoomVideoSDKRawDataMemoryModeHeap;
```